**`oauth_scope` limits on Remove Federation Rule Workspace**

Remove Federation Rule Workspace is the Claude API endpoint for disabling a workload identity federation rule for a workspace. With an OAuth token, it can manage rules whose `oauth_scope` is `workspace:developer` or `workspace:inference`. For rules with any other scope, a Console session may be needed. The rule's `oauth_scope` is separate from the scope of the caller's own token, which must be `org:admin`.